**`fallbacks` alongside a credit token**

`fallbacks` must come out of the request body when your own retry sends a fallback credit token, the token that redeems credit after a Claude model refuses. If the declined request contained this line, the retry omits it:

```json
"fallbacks": "default"
```

Other edits are restricted as well. When redeeming a credit, change only what the fields-that-must-match rules for fallback credit allow.